The Claude Code Security Reviewer Action's documentation names four common customizations of false positive filtering instructions. Technology-specific exclusions remove findings that don't apply to the tech stack. Infrastructure assumptions document security controls at the infrastructure level. Compliance requirements adjust the criteria based on an organization's compliance needs. Development practices reflect the team's security practices and tooling. The action lives in the GitHub repository anthropics/claude-code-security-review.